The `SKILL.md` file of the `config-guide` skill, in the claude-tag-troubleshoot plugin, is an index. It tells Claude to read the reference file that matches the @Claude configuration topic the user is asking about, and it describes each of those files as short and self-contained. There are five reference files, all stored in the same directory as `SKILL.md`.